**Before touching our Claude Platform on AWS workspaces, I'd like to know which changes start Access Transparency, and whether I can undo that afterwards.**

Two changes start it. With Enterprise Frontier Safeguards (EFS) or Enterprise Data Controls, Claude Platform on AWS turns on Access Transparency automatically when you turn on EFS for a workspace or attach a customer-managed key to it. Either one is sufficient.

You can't undo it, because Access Transparency can't be turned off. The feature records an `anthropic_access` event in your Compliance API Activity Feed when someone at Anthropic views data that it covers. It turns on one workspace at a time, so attaching a key to one workspace triggers it for that workspace alone.